Memory entries, the items Claude saves from conversations, are stored with encryption at rest in Claude Team and Enterprise organizations. They outlast the conversation they came from: when a conversation is deleted, including under a retention period, the entries generated from it aren't removed. Members can delete individual memories themselves, as long as memory is on.